When an engineer set up persistent notes for a podcast-editing agent, he filled in the descriptive text the way he labels things for teammates: "Created by Sam for the audio sprint." That line helps a colleague and says nothing about what is inside.

The `description` of a Claude Managed Agents memory store (public beta) has a different reader. A memory store is a collection of text documents that persists across sessions, and its `description` is passed to the agent so that it knows what the store contains. It should be written for the model and state the contents directly, as in this Python call:

```python
store = client.beta.memory_stores.create(
    name="Podcast Editing Notes",
    description="Per-show editing preferences: intro length, music cues and chapter naming.",
)
```